**Q: Am I right that the ICD-10-CM Coding Skill checks each code against a current reference, so newer codes like F32.A aren't missed?**

Yes. Verified lookup is one of the three things that the ICD-10-CM Coding Skill in the Claude for Healthcare plugin does when it turns a clinical note into diagnosis codes. Every code is confirmed against a current ICD-10-CM source rather than recalled from memory.

The stated purpose is to handle post-2022 code-set changes correctly, and the skill's README gives F32.A as its example of such a change. The confirmation happens through the ICD-10 Codes connector, which is bundled with the plugin and handles all of the skill's code lookup.